**Since Claude Mythos 5.1 is restricted, I figured it only runs on Anthropic's own API. Do we have to leave our cloud provider to use it?**

Not if your provider is Amazon, Google or Microsoft. Claude Mythos 5.1 is offered on six platforms:

- Claude API
- Amazon Bedrock
- Amazon Bedrock (bedrock-runtime)
- Claude Models on Google Cloud (Google managed)
- Claude Models on Google Cloud (Anthropic managed)
- Microsoft Foundry

The restriction concerns who may use the model. Claude Mythos 5.1 is available only to organizations verified through Anthropic's verification programs, such as the Cyber Verification Program. To request access, your organization applies to the program that covers its use case.